A module of `@zoom/rivet`, Zoom's Rivet JavaScript package, generally follows a common layout, according to the Rivet Reference Map in the partner-built Zoom plugin for Claude. It exposes one or more `*Client` classes, an `*Endpoints` wrapper class and an `*EventProcessor`, where the asterisk stands for the start of the name. It also exposes two receivers, `HttpReceiver` and `AwsLambdaReceiver`, along with shared option, type and error surfaces. The map says "generally", so it describes the usual pattern rather than a guarantee for every module.